**Am I right that Claude has been available in Perplexity from the start, and wasn't bolted on later?**

Yes, by Anthropic's account. Anthropic's customer story says that Perplexity, the answer engine founded in 2022, offered Claude models for users to power their searches since its launch. The story adds that as new Claude models came to market, Perplexity quickly updated its AI workflows to integrate the latest ones, and it names Claude 3.5 Sonnet as one of the models brought in that way. Anthropic frames this as part of the Perplexity team's effort to provide the best possible AI-powered search experience while balancing cost and performance.